Late on a Friday, a startup's only developer finishes a fix to an example script and wants to know what to run before saving the change to version history. For Claude Cookbooks (anthropics/claude-cookbooks), the repository's CLAUDE.md gives one instruction under quality checks: run `make check` before committing.

```bash
make check         # Run format-check + lint
```

That command runs a format check and linting together. If it reports problems, `make fix` auto-fixes issues and formats the code.

A second layer comes from the repository's pre-commit hooks, which validate formatting and notebook structure. They are installed during setup with `uv run pre-commit install`, and he can run them over every file with `uv run pre-commit run --all-files`. Running quality checks is also part of the last step when adding a new cookbook, just ahead of submitting a PR.